A running club's race-finder app is meant to look up upcoming events on a few trusted sites, compute pace tables, and update a calendar file. Its volunteer developer avoids anything labeled beta and wonders how much she must write herself.

Claude Models on Google Cloud (Anthropic managed), the Claude API reached through a Google Cloud project, offers tools for each job, and none is marked beta:

- **Finding and reading event pages:** the web search tool and the web fetch tool, each with dynamic filtering.
- **Staying on trusted sites:** web domain restrictions.
- **Computing pace tables:** the code execution tool.
- **Running commands and changing the calendar file:** the bash tool and the text editor tool.

Before choosing a model, she should read the **Availability** section of each tool's page to see which models support it.